**Inspector is on localhost. How does my MCP server get Events webhooks to it?**

Through a tunnel, because an MCP server only delivers Events webhooks to a public `https` address. Run either command against the UI port of the MCP Inspector web client:

```bash
ngrok http 127.0.0.1:6274
cloudflared tunnel --url http://127.0.0.1:6274
```

Then give the tunnel's URL to the Inspector in one of three ways: the `--webhook-public-address` flag, the `MCP_WEBHOOK_PUBLIC_ADDRESS` environment variable, or **Client Settings → Webhook receiver (Events)**. Deliveries arrive at `POST /webhooks/events`.

The tunnel forwards the whole port. Don't add its hostname to `MCP_INSPECTOR_ALLOWED_HOSTS` or `ALLOWED_ORIGINS`, which would serve the page and its API token to anyone with the URL, and don't use `--dev` behind it.